Before he tries any new tool, a home-care nurse likes to read what its description says about where information goes. He is considering one that would help him prepare for a continuing matter with his state licensing board, so he checks this point first.

The tool is BoardWise, a read-only educational MCP server, meaning a set of tools that Claude can use, offered as a plugin on the Claude marketplace. Its listing addresses his question in one sentence: "No personal or case data is transmitted, stored, or sent to third parties." The statement covers two kinds of data, personal data and case data, and it rules out three actions: transmitting, storing, and sending to third parties. This is the listing's own claim about BoardWise, which gives licensed professionals general educational information and not legal advice.